**Q: As an admin, can I let developers keep signing Claude Code's model requests with their own Azure or Google Cloud credentials after we've chosen in-app sign-in?**

Only in one configuration. On Claude Code versions that have your in-app sign-in, a developer's own credentials sign model requests when both of these are true in the Enterprise Admin Console:

- The sign-in flow is `broker`.
- The switch **Allow Claude Code to sign in with the browser instead of the Entra broker** is off.

This happens because Claude Code in the terminal can't use the OS identity broker. After you turn the switch on, Claude Code 2.1.345 and later signs developers in with the browser. As long as **Credential kind** keeps its value, no other console setting lets developers' own credentials sign model requests.